Half of a setup script passes and half fails at a company that makes an inventory assistant for bookstores. An admin has already turned on **Allow API keys to perform sensitive actions** in the Claude Console, so the script's Console Admin API key can now invite members. Other Admin API calls still don't go through.

The setting doesn't unlock everything for this key type. A Console Admin API key doesn't belong to a user or service account, and for that reason it still can't:

* set a workspace's External Storage or human review
* add, change, or delete an OpenTelemetry destination, or change which workspaces it covers
* send the `data_controls` requests

An access token is the credential for these steps. A script limited to API keys can use a personal key or service account key that's scoped to the organization.